Partway through a `tools/call`, a Model Context Protocol (MCP) server may find that it needs user input or an LLM completion. On the Streamable HTTP transport in revision 2026-07-28, it cannot ask by sending an independent JSON-RPC request to the client. Whether the need is elicitation, sampling or roots, the server places it in the result of the client's own request, listed under `inputRequests` (an `elicitation/create`, for instance). That result type is `InputRequiredResult`, and the overall pattern is called Multi Round-Trip Requests, or MRTR.